**Q: `main.log` says "couldn't check its repository". Meaning? Will people lose their plugins?**

Nobody loses plugins. In Claude Desktop on 3P, that message means the git host gave no clear answer on whether your plugin marketplace's repository is private. A plugin marketplace is the `marketplace.json` catalog that lists your organization's Claude plugins.

The consequence applies to an unpinned git marketplace, meaning one whose configuration entry has no pin. With this message in the log, Claude Desktop doesn't install or update anything from that marketplace automatically.

Users keep the plugins that they already have, and they can still install plugins and update them by hand. If someone needs a new plugin or a newer version right away, they can get it themselves.